A request to a FHIR server's `/metadata` endpoint returns a resource that, in the `fhir-developer` skill's example, states its kind, FHIR version and format:

```json
"kind": "instance",
"fhirVersion": "4.0.1",
"format": ["json"]
```

A `rest` entry with `mode` set to `server` then lists Patient with the `interaction` codes `read`, `create`, `update`, `delete` and `search-type`. Its `searchParam` entries are `name` as string, `identifier` as token and `birthdate` as date. The skill, part of Anthropic's Claude for Healthcare plugin, identifies this resource in its resource examples reference as the CapabilityStatement.